A media buyer at a small agency runs display ads for three clients and spends much of her day with Claude open, drafting briefs and checking plans. She wonders whether she can also handle her ad campaigns from that same conversation instead of switching windows all afternoon.

The Claude marketplace on claude.com lists a plugin for this purpose, called Display & Video 360 by Markifact. Display & Video 360 is commonly shortened to DV360. The plugin lets users create, manage and report on DV360 from within Claude. Its listing opens with the line "Create, manage and report on DV360 in Claude."

To look into it, she can open the listing at https://claude.com/marketplace/plugins/display-video-360-by-markifact. Markifact's listing adds that every change waits for the user's approval, so she would sign off on each edit to a client's campaigns.